The Claude Developers Discord is a community that connects developers who are building with the Claude Agent SDK, Anthropic's kit for programmatically creating AI agents with Claude Code's capabilities. Members can get help there, share feedback, and discuss their projects with one another. The address for joining is https://anthropic.com/discord.